Entries in the `usage.iterations[]` array share five fields when a request uses the Claude API's advisor tool (beta header `advisor-tool-2026-03-01`): `type`, `input_tokens`, `cache_read_input_tokens`, `cache_creation_input_tokens` and `output_tokens`. An entry typed `message` describes a run of the executor model that produces the response. An entry typed `advisor_message` describes a call to the advisor model and carries a sixth field, `model`, which names that advisor:

```json
{
  "type": "advisor_message",
  "model": "claude-opus-5-6",
  "input_tokens": 823,
  "cache_read_input_tokens": 0,
  "cache_creation_input_tokens": 0,
  "output_tokens": 1612
}
```